**Writing the replay function for a message thread in Python**

In the Claude Messages API, a message thread (beta, header `message-threads-2026-08-12`) holds a conversation on the server, so each continue request carries only new messages. Your code still keeps its own copy, because a lost thread is rebuilt from that copy.

Two checks come before any replay. First, confirm that the 404 has `error.details.error_code` equal to `thread_not_found`. A request naming a model that doesn't exist also gets a 404, and the thread error never states its cause. Second, compare the `passthrough` user profile ID with the one on the create request. If you added, changed or omitted it by accident, fix the ID and retry, since a replay can lose earlier thinking blocks.

```python
def replay(client, history, system, tools):
    # history ends with the new messages
    for message in history[:-1]:
        if isinstance(message["content"], list):
            for block in message["content"]:
                block.pop("cache_control", None)

    response = client.beta.messages.create(
        model="claude-opus-5-6",
        max_tokens=1024,
        system=system,
        tools=tools,
        messages=history,
        thread={"type": "create"},
        betas=["message-threads-2026-08-12"],
    )
    return response
```

The loop clears old `cache_control` breakpoints. Inside a thread they could never be moved or removed, because a continue request can't resend an earlier message. In a replay every message is sent again, so leftover breakpoints can push the request past the limit of 4. If you place message breakpoints by hand, keep one on the final block.

The call sends the entire conversation along with `system` and `tools`. Before calling it, take any response that stopped with `schema_enforcement_failed` out of `history`. The next turn then passes the returned `response.id` as `previous_message_id`.